`client.with_middleware()` does not modify the Anthropic Python SDK client it is called on. It produces a copy carrying the added middleware, and that copy uses the same HTTP client as the original. Because the HTTP client is shared, the copy must not be closed. In this example, `timing_middleware` is a middleware function written by the developer, and `timed_client` is the copy that stays unclosed.

```python
timed_client = client.with_middleware(timing_middleware)
message = timed_client.messages.create(
    model="claude-opus-5-6",
    max_tokens=1024,
    messages=[{"role": "user", "content": "Hello, Claude"}],
)
```